Running a plan through its worst day before trusting it is the stated purpose of a Claude marketplace plugin made by Lex from SigmaStudioz. The worst-day run comes first in this approach, and trust in the plan comes second. On claude.com, the plugin is listed under the name "What If the Stress-Tester Built This."